**`tool_removal` and `tool_addition` with a tool list fixed up front (beta)**

`tool_removal` takes a tool away from Claude and `tool_addition` offers one, each as a block in a system message. When every tool is known at the start, declare them all on the first Claude API request, mark the later ones `defer_loading: true`, and then name the tool:

```json
{
  "role": "system",
  "content": [
    {
      "type": "tool_addition",
      "tool": { "type": "tool_reference", "name": "search_tickets" }
    }
  ]
}
```

Send either beta header: `inline-tools-2026-09-15` or `mid-conversation-tool-changes-2026-07-01`.